**I own our IT help channel and we just switched on Claude Tag. How do I know its answers actually match our policies?**

Check a sample yourself during the first weeks. Read some of Claude Tag's answers in the channel, open the article linked in each one, and compare the answer against the policy. Where the two don't match, correct Claude in that same thread. You aren't expected to review every reply, since the practice is to read some of them, but each answer you do read should be checked against the linked article itself. This review is the owner's job, and the thread where the mismatch appeared is the place for the correction.